A developer of a restaurant inventory app has a signup script, written for the Claude API, that registers each restaurant group using an API key. The company is moving to Claude Models on Google Cloud (Anthropic managed), and he wonders whether the script can stay as it is.

It needs changes. What the script creates are user profiles, which let requests be attributed to individual end customers. On Claude Models on Google Cloud (Anthropic managed), they are created in the company's organization on that platform, and authentication uses Google Cloud credentials. An API key is not the credential here.

He has two ways to reach the platform. One is the latest version of the SDK client for Claude Models on Google Cloud (Anthropic managed). The other is the organization-level base URL. Profiles created in that organization need no linking step before the app starts sending their IDs on that platform.